`is_de_fdr_0.05` and `lfc_mean` are the two columns that decide significance in the totalVI CITE-seq reference of the scvi-tools skill, part of Anthropic's Bio-Research plugin. They belong to `de_rna`, the result of RNA differential expression between two Leiden clusters. A gene is kept only if `is_de_fdr_0.05` is true and the absolute value of `lfc_mean` exceeds 1; meeting one condition alone is not enough.

```python
de_rna = model.differential_expression(groupby="leiden", group1="0", group2="1")

de_sig = de_rna[
    (de_rna['is_de_fdr_0.05']) &
    (abs(de_rna['lfc_mean']) > 1)
]
```